A team with an idea for an application, an agent or a workflow may not want to assemble and manage the infrastructure underneath it. The Claude Marketplace listing for Tines 3B says that the platform removes that need: teams build with Claude, and Tines provides the infrastructure. This is the listing's own claim about Tines 3B.